One business term can refer to several entities, some identifiers for "users" inflate counts while another gives accurate ones, and deprecated product names can linger as frozen values in the data layer. Anthropic has Claude clarify which entity a term means, use current product names in its writing while filtering on the old values, and look up unknown terms in internal docs instead of guessing. This guidance makes up much of the Business Context portion of the warehouse skill skeleton that Anthropic published on June 3, 2026.